Top-line reporting and actual revenue call for different figures in the sample ShopCo skill from Anthropic's `data` plugin. The top-line number is the total value of orders before any returns or discounts are taken off, which is Gross Merchandise Value, or GMV. Subtracting returns and discounts from it gives the number meant for actual revenue, Net Merchandise Value, or NMV. Both definitions belong to the glossary that the `data-context-extractor` example skill supplies for ShopCo, a fictional e-commerce company.